"No refusals this week, so every client must be cleared," reads the status note at a company that drafts construction bids with Claude. The note relies on counting 400 responses with the code `storage_not_approved`.

That count can't support the conclusion. The company offers Enterprise Frontier Safeguards (EFS) to its customers on Claude Platform, and in a workspace with EFS on, Anthropic can refuse requests with approval errors such as this one. Some requests from an unapproved user profile might not be refused, though, so the error shouldn't be used to find unapproved profiles.

Requests that get through are still under EFS, and the workspace's bucket holds their safety data. To see where a client stands, the team can retrieve the client's user profile and read its EFS status in `programs.efs`.